**Why 1568x882 is not a size the standard tier accepts**

At first glance 1568x882 looks valid for a standard-tier Claude model (any model other than Claude 4.7 and later), since its long side equals the 1568 px maximum. Counting 28-pixel steps gives 56 across and 32 down, or 1792, and the tier allows only 1568. The Claude API therefore processes a 1920x1080 screenshot at 1456x819. The cap responsible is the visual-token limit, and for most photos and screenshots it binds before the edge limit does, so a scale factor taken from the edge alone gives the wrong dimensions.